Advisor-side `caching` pays off only when a conversation consults the advisor model often enough. In the Claude API's beta advisor tool, two or fewer calls per conversation means the cache write costs more than the reads save. Around three calls the setting breaks even, and beyond that the benefit grows. Turn it on for long agent loops and leave it off for short tasks.